Seeing Claude list a repository's pull requests in Slack is how an admin knows that GitHub is connected properly to Claude Tag, the product that brings Claude into Slack channels for Team and Enterprise organizations. The repository in the question has to be one that was granted to Claude. A suitable message, with `your-org/your-repo` replaced by that repository, looks like this:

```text
@Claude list the open pull requests in your-org/your-repo and who each one is waiting on
```

Run this GitHub check once the GitHub connection is in place.